Content generation effectiveness is a task metric for a Claude customer support chatbot that covers both timing and quality. It measures how successfully Claude determines when to generate informational content and how relevant that content is. In a car insurance implementation, this means checking how well Claude identifies the moment to generate a quote and how accurate the quote is. The target is 100 percent accuracy, since this information is vital for a successful customer interaction.